**I'm debugging an integration and want to see the HTTP status and headers that the Claude API sends back. The Anthropic C# SDK only gives me a `Message`. Is the HTTP layer reachable?**

Yes, through `WithRawResponse`. Put that prefix before any HTTP method call on a client or a service, and you get access to the response headers, the status code and the raw body. With `client` as your `AnthropicClient` and `parameters` as a `MessageCreateParams`:

```csharp
var response = await client.WithRawResponse.Messages.Create(parameters);
var statusCode = response.StatusCode;
var headers = response.Headers;
```

`StatusCode` carries the HTTP status and `Headers` carries the response headers. If you want the underlying .NET object, the `RawMessage` property exposes the raw `HttpResponseMessage`.